To keep unattended scheduled task runs from sending files to an organization's managed MCP servers or saving the files those servers offer for download, an administrator of Claude Desktop on 3P (19.56994.0 or later) can make every approval count for nothing. The setting for this is `mcpScheduledTaskApprovalLifetimeDays`, with the value `0`. Two cases remain possible: a file can still arrive inside a tool's result, and in 20.10192.0 or later someone present at the computer can allow files during the run itself.